When a team wants every developer on a project to start from the same configuration and context without extra effort, Anthropic suggests placing one shared file at the repository root and checking it in. That file is CLAUDE.md, which records repository conventions, environment setup and project-specific behaviors for Claude Code. The advice appears in Anthropic's article "How to scale agentic coding across your engineering organization."